**Q: Beyond document handling, did DXC report any results with Claude on regulatory work?**

Anthropic's case study on DXC Technology reports two. First, DXC embeds new regulatory rules in days with Claude, where that work historically took 12 to 18 months across the insurance industry. Second, DXC stood up a working version of a complex, regulated benefits calculation in eight hours, and it was 80% right on the first pass. That calculation came from a workers' compensation use case: the pre-injury average weekly earnings figure, which determines what an injured worker receives while recovering. The remaining 20% of the decision-making went to claims experts for review.